Anthropic describes the security of its systems and user data as its top priority. The company also says it appreciates the work of security researchers who act in good faith when identifying and reporting potential vulnerabilities. Researchers with something to report are directed to Anthropic's Responsible Disclosure Policy, where the "How to Submit a Report" section appears.